Workflow runs in Claude Managed Agents dynamic workflows spend tokens through the agents that they start. The workflow that starts those agents is written by the agent itself. For that reason, a cost review asks whether the agent starts workflow runs, and if so, reads the workflow before any change is made to the agent or to the application's code. That reading has a price: it is a paid model call.